Batch processing and prompt caching both appear in the Messages API material of the `claude-api` skill, an open-source Agent Skill for building with the Claude API. Batch processing runs offline at 50 percent cost, and the skill gives Claude guidance on it. The prompt caching material has three parts: prefix-stability design, breakpoint placement, and an audit for silent invalidators.